**Do we have to restart our incident thread after adding Sentry?**

*We were halfway through an outage discussion with Claude when our admin finally connected Sentry to Claude Tag. I'd rather not lose the context by opening a fresh thread.*

You can stay where you are. In an existing thread, ask Claude to use the service by name, for example by telling it to check Sentry for the error you're discussing. Only new threads pick up the Claude Tag Sentry connector on their own, so a conversation that began earlier needs that explicit request. The thread also has to be in a channel where the Sentry connector is on.